The content of Jonas's first company digest from Claude was right, but the page looked basic. He is an HR generalist with no design background, and his prompt had said only which week and which Slack channels to cover.

What his prompt lacked was descriptive design language. Phrases such as "print-like typography" or "institutional publishing elements" lead Claude to design and format a newsletter in the manner of digital publications and online news sites. Without such descriptions, Claude may default to more basic formatting. Jonas can add a few lines to his request:

```
Use a dense but readable layout. Print-like typography with tight
leading. Include institutional publishing elements. This should
look hand-crafted by an editorial designer.
```

Tight leading means close spacing between lines of text.